**What does the Rust client do if our gateway answers 401 to a token I supplied?**

It refreshes the token. When you give the Anthropic Rust SDK (beta) your own access tokens through the client builder's `credentials()` method, you pass an async function that fetches a token. The client keeps that token cached and refreshes it in two situations: before it expires, and after a 401 response.

`credentials()` exists for cases such as sending Claude API traffic to a gateway behind your company's sign-in. It is chained on `ClientBuilder::from_env()`, alongside `.base_url("https://gateway.example.com")` when a gateway is involved, and followed by `.build()?`. Your part is the function that fetches one token, while the caching and the timing of refreshes belong to the client.